**Q: I'm new to administering Claude Desktop for our team on a third-party deployment. Can I stop people from making their own skills?**

Yes. Set `skillCreationEnabled` to `false`. Claude Desktop v1.25927.0 (2026-08-04) added this key for third-party (3P) deployments to control whether users can create and upload their own skills. It defaults to on, so users can create and upload skills until you change it. Setting it to `false` has two effects: the creation and upload surfaces are hidden from users, and Claude's skill-creation tools are turned off. You can find the setting in the Setup window, under workspace restrictions.